Omar tests a stateless Model Context Protocol (MCP) weather tool. He resends the `get_weather` call, but his `inputResponses` object, which carries answers to the server's questions, holds only a key called `not_requested_info`. He needs to know what his server should send back.

This falls under the ephemeral workflow of Multi Round-Trip Requests (MCP proposal SEP-2322, Final, created 2026-02-03), in which no state accumulates on the server. When a retried `tools/call` lacks required information, the server asks for it again with a result like this:

```json
{
  "resultType": "input_required",
  "inputRequests": {
    "github_login": {
      "method": "elicitation/create",
      "params": {
        "mode": "form",
        "message": "Please provide your GitHub username",
        "requestedSchema": {
          "type": "object",
          "properties": { "name": { "type": "string" } },
          "required": ["name"]
        }
      }
    }
  }
}
```

The object goes in the JSON-RPC `result` field. Omar checks the current MCP specification too, because the proposal omits changes made after finalization.